# How to Work on the Computer-Use Demo in claude-quickstarts

The Computer-Use Demo in Anthropic's claude-quickstarts repository provides an environment and tools that Claude can use to control a desktop computer. These steps follow the repository's CLAUDE.md development guide.

**1. Prepare the environment and build the Docker image.**

```bash
./setup.sh
docker build . -t computer-use-demo:local
```

**2. Start the container.**

```bash
docker run -e ANTHROPIC_API_KEY=$ANTHROPIC_API_KEY -v $(pwd)/computer_use_demo:/home/computeruse/computer_use_demo/ -v $HOME/.anthropic:/home/computeruse/.anthropic -p 5900:5900 -p 8501:8501 -p 6080:6080 -p 8080:8080 -it computer-use-demo:local
```

This command hands the container your API key, mounts the `computer_use_demo` source directory and your `.anthropic` directory, and exposes ports 5900, 8501, 6080 and 8080.

**3. Write Python in the demo's style.** Give functions and variables snake_case names and classes PascalCase names. Sort imports with isort using combine-as-imports. When a tool fails, use the custom `ToolError`. Annotate the types of all parameters and return values, and build classes with dataclasses and abstract base classes.

**4. Check the code.**

```bash
ruff check .
ruff format .
pyright
pytest
```

In order, these lint the code, format it, check its types and run the tests. To run only one test, name it after the file path:

```bash
pytest tests/path_to_test.py::test_name -v
```

**5. Record the change where required.** The guide has one legal rule. If a file you edited carries a copyright notice, add the change to the CHANGELOG.md file of that subdirectory.